# Auditing CI environment variables that affect Claude Platform on AWS

A shared CI runner often carries variables from several projects. The beta SDK client for Claude Platform on AWS reads some of them, so each one deserves a check.

**Is `ANTHROPIC_AWS_API_KEY` set?** If so, any client created without credentials sends that key in an `Authorization: Bearer` header and does not sign with AWS Signature Version 4 (SigV4). The variable is step 4 of credential precedence, and the default AWS credential provider chain is step 5. A pipeline meant to use the runner's AWS role should unset the variable or pass credentials explicitly.

**Do jobs pass credentials in code?** Anything passed at creation beats both the variable and the default chain. In Python naming, the order among those options is:

1. `api_key`, sent as a bearer header
2. `aws_access_key` with `aws_secret_key`, signed with SigV4
3. `aws_profile`, signed with SigV4 under the named profile

A job that passes both `api_key` and `aws_profile` therefore uses the key.

**Are both region variables present?** Suppose the runner sets them to different values. The client's `aws_region` option wins first, then `AWS_REGION`. `AWS_DEFAULT_REGION` is consulted only after those two. Every SDK except Java tries it as this fallback.

**Is the region only in the AWS config file?** The answer depends on the language. TypeScript and Rust look in that file once the environment variables yield nothing. Java ignores the environment unless the code calls `AwsBackend.fromEnv()`, and that call uses the default AWS Region provider chain, which also consults the config file and EC2 instance metadata. Python, Go, C#, PHP and Ruby jobs should get their region from the client option or from an environment variable.